**If many of our customers' Claude traffic goes through one workspace with Enterprise Frontier Safeguards on, how does Anthropic know whose request is whose?**

Through user profiles. A user profile is an API record that Anthropic uses to distinguish the requests of one customer or application from your own requests and from those of your other customers. A single workspace with Enterprise Frontier Safeguards (EFS) enabled can carry traffic for many customers, which is why each request includes the ID of a user profile. EFS is the feature that stores customer safety data in a bucket held by you or the customer, and offering it to your customers is in beta.